**Shouldn't a GitHub federation rule just use `subject_prefix`?**

*I've always matched GitHub Actions tokens on the subject. I planned to do the same in my Claude Platform workload identity federation rule.*

Match on `claims` instead. GitHub writes the token's subject (`sub`) in several formats, which makes `subject_prefix` the wrong thing to rely on. When you call `client.beta.organization.federation.rules.create` in the Python SDK (Admin API, `org:admin` OAuth token required), pass a `match` argument in this pattern:

```python
match={"audience": "https://api.anthropic.com",
       "claims": {"repository_id": "<repo-id>", "repository_owner_id": "<owner-id>",
                  "ref": "refs/heads/main", "event_name": "push"}}
```

These claims pin the rule to one repository, its owner, the main branch and push events. The `audience` has a counterpart on the GitHub side: your workflow must request `https://api.anthropic.com` as its audience.